Some access levels may no longer be open to a company after it connects its staff-use Claude organization with its customer-traffic organization, and that connection is permanent. It's made to get the Enterprise Frontier Safeguards (EFS) beta for the internal organization. A company that expects to apply for such a level should ask its Anthropic account team first. The levels in question belong to the Cyber Verification Program (https://support.claude.com/en/articles/14604842).